`@beta_tool` is a decorator in the Anthropic Python SDK that turns a pure Python function into a tool for tool use, also known as function calling. It generates the tool schema from the function's signature and docstring, and it is imported from `anthropic`.

```python
import json
from anthropic import Anthropic, beta_tool


@beta_tool
def get_weather(location: str) -> str:
    """Get the weather for a given location.

    Args:
        location: The city and state, for example, San Francisco, CA
    """
    return json.dumps({"location": location, "condition": "Sunny"})
```

In this function, the signature declares `location` as a string, and the docstring's `Args:` section describes that parameter.